**Is a plugin version ID safe to use as a cache key for reviewed archives?**

*Our security team keeps pulling the same archives from the Claude Enterprise Plugins API night after night.*

Yes for the files, since a plugin version's files never change. Once a version has been reviewed, your job can skip `GET /v1/organizations/plugins/{plugin_id}/versions/{version}/content` for it, with one exception: download it again if its `content_scan` (the scan result) has changed since that review.

Store the scan result alongside the version ID so you can compare. A scan-only change doesn't move the plugin's `updated_at`, so compare the scan itself. If every scanned plugin in a response reads `scan_unavailable`, results might be unavailable, and that should not be counted as a change.